# Worked Example: Setting Up a Team in Zoom Revenue Accelerator

Suppose a developer needs to create a team, staff it, rename it and place it under a different parent. The endpoints below come from the Revenue Accelerator API inventory in the partner-built Zoom plugin of anthropics/knowledge-work-plugins. Each path follows the base URL `https://api.zoom.us/v2`, and `{teamId}` stands for the team's identifier. Operation IDs appear after each path.

The team is created first and then read back:

```
POST /zra/team              CreateTeam
GET  /zra/team/{teamId}     GetTeamDetail
```

To see which team users are unassigned, the developer calls an endpoint that takes no team identifier:

```
GET /zra/team/unassigned_team_users     ListUnassignedTeamUsers
```

Managers and members are assigned through separate paths, each with a POST to assign and a GET to list:

```
POST /zra/team/{teamId}/team_managers   AssignTeamManagers
GET  /zra/team/{teamId}/team_managers   ListTeamManagers
POST /zra/team/{teamId}/team_members    AssignTeamMembers
GET  /zra/team/{teamId}/team_members    ListTeamMembers
```

Renaming and moving both use PATCH, but on different paths. The first call updates the team name, and the second moves the team to a new parent:

```
PATCH /zra/team/{teamId}                UpdateTeam
PATCH /zra/team/{teamId}/parent_team    MoveTeam
```

If the developer later wants to take things apart, DELETE serves three purposes. On the manager path it unassigns managers, on the member path it unassigns members, and on the team path it deletes the team:

```
DELETE /zra/team/{teamId}/team_managers   UnassignTeamManagers
DELETE /zra/team/{teamId}/team_members    UnassignTeamMembers
DELETE /zra/team/{teamId}                 DeleteTeam
```

The order of calls here is illustrative. The exact scopes for each call should be checked on its Zoom API Hub operation page.